**`SessionMessage` in the Python Agent SDK**

`SessionMessage` is the type of each item that `get_session_messages()` returns in the Python Agent SDK. Its `type` is the message role, either `"user"` or `"assistant"`. `uuid` is the unique message identifier, and `session_id` identifies the session. `message` holds the raw message content and is typed `Any`. Two `str | None` properties, `parent_tool_use_id` and `parent_agent_id`, describe subagent messages; `parent_agent_id` requires Python Agent SDK 0.2.140 or later.

```python
from claude_agent_sdk import get_session_messages

for msg in get_session_messages("550e8400-e29b-41d4-a716-446655440000"):
    print(msg.type, msg.uuid, msg.session_id, msg.message)
```